**Managing a service account through the Claude API**

Making a new service account in the Claude API takes a `POST` to `/v1/organizations/service_accounts` (Create Service Account), and a `GET` on that path lists them (List Service Accounts). To read or change a single one, use `/v1/organizations/service_accounts/{service_account_id}`: `GET` retrieves it (Get Service Account) and `POST` updates it (Update Service Account). Archiving is a `POST` to `/v1/organizations/service_accounts/{service_account_id}/archive`, named Archive Service Account. None of these calls accepts an Admin API key; each one needs an OAuth access token scoped to `org:admin`.